Tweaking a system prompt or adding a tool does not justify a brand-new agent in the Claude Managed Agents beta. Agents are versioned: running sessions keep the version they pinned, and new sessions get the latest one or pin a version with `{type: "agent", id, version}`. Calling `agents.create()` on every run piles up orphaned agents and adds create latency for nothing. The right order is to create the agent first, once, then start sessions against it, and update it with `POST /v1/agents/{id}`. For agents synced by `ant apply`, change the file and re-run instead.